A company that Daniel follows has just reported its earnings. He is a junior analyst, and his manager wants to know whether the numbers came in above or below what the market expected and which points matter most.

The Equity Research plugin for Claude lists this job under the name Earnings Analysis. Its marketplace listing gives this example prompt:

```
Analyze AAPL earnings results vs consensus estimates and highlight key takeaways
```

The prompt has three parts. It names the company by its ticker, AAPL. It asks for a comparison of the earnings results against consensus estimates, which is the expectation that Daniel's manager is asking about. It then asks for the key takeaways to be highlighted. With Equity Research added to Claude, Daniel can follow the same wording and replace AAPL with the ticker of the company that he covers.